`/start` is the initialization command of the Productivity plugin, which is listed in the Claude marketplace. Running it initializes three things: tasks, memory, and the visual dashboard. These match the plugin's three components of task management, workplace memory, and a visual dashboard, through which Claude gains a persistent understanding of the user's work.

```
/start
```